**I typed `/setup` in Claude Code hoping to configure Amazon Bedrock and nothing for it showed up. Does that command not exist?**

It exists, but it's hidden. `/setup-bedrock` stays out of the command menu until the environment variable `CLAUDE_CODE_USE_BEDROCK=1` is set, so before then you have to type the whole name yourself:

```
/setup-bedrock
```

The command opens an interactive wizard that configures three things for Amazon Bedrock: authentication, region, and model pins. If this is your first time using Claude Code with Bedrock, there's a second way in, since the login screen also leads to the same wizard.